**Can I take the wait tool away once a Claude Messages API conversation contains async tool results?**

Not in a way that leaves it unavailable at the end of the request. The wait tool is the tool that Claude calls to wait on async calls. In any request with a running result (a result for a call still in progress) or a late result (one sent afterward for such a call), the wait tool must be available after the last message. Otherwise, the request returns a 400 error.

Keep this in mind if you use mid-conversation tool changes (beta), where `tool_removal` blocks withdraw tools and `tool_addition` blocks define them. Whatever changes occur along the way, the wait tool has to be available once the last message is reached.